# Exercise: a current-status line in Python

**Task.** A command-line tool streams long answers from `claude-opus-5-6`, and its users wait with no output while Claude thinks. They want to know what Claude is doing, and they don't want to read the reasoning. Pick the feature and write the loop.

**Choosing.** A thinking summary suits showing the reasoning, and progress updates suit showing only the notes between tool calls. A status line calls for thinking titles, a beta feature of the Claude Messages API that streams short descriptions of Claude's current work.

**Solution (Python SDK).**

```python
import anthropic

client = anthropic.Anthropic()

with client.beta.messages.stream(
    model="claude-opus-5-6",
    max_tokens=16000,
    betas=["thinking-display-titles-2026-12-01"],
    thinking={"type": "adaptive", "display": "titles"},
    messages=[{"role": "user", "content": "Plan a split of a monolith into three services."}],
) as stream:
    for event in stream:
        match event.type:
            case "thinking":
                if event.thinking:
                    print("[status]", event.thinking, end="", flush=True)
            case "text":
                print(event.text, end="", flush=True)
```

**Why it works.** On the wire, every title is a separate `thinking_delta` that ends in a newline, which is why `end=""` still gives one title per line. The `if` discards events with an empty `thinking` string. A graphical interface would overwrite its label so that only the newest title shows.

**Follow-up 1: does this require adaptive thinking?** No. Titles work with extended thinking too, on Claude 4 and later models.

**Follow-up 2: would it carry over to Managed Agents?** No. Agents have no `thinking` field and so no display setting, and titles are limited to the Messages API. An agent's progress is tracked through session events.